**Q: To stop Claude from running my deploy skill by itself, I set `user-invocable: false` in the frontmatter, correct?**

That is the wrong setting. According to the claude-automation-recommender skill in the claude-code-setup plugin, `user-invocable: false` makes a skill Claude-only, which suits background knowledge. For a skill with side effects such as deploy, commit or send, use `disable-model-invocation: true`, which makes it user-only. The frontmatter, the YAML block at the top of `SKILL.md`, looks like this in the recommender's template:

```yaml
---
name: [skill-name]
description: [what it does]
disable-model-invocation: true  # for user-only
---
```

Omitting both settings is the default, and then both the user and Claude can invoke the skill.